Yuki, a data engineer at a game studio, stores many kinds of API responses in one table. To tell which rows record a person joining a team space, she currently guesses from the combination of keys in the JSON.

A fixed label already exists for this. The Claude API's Create Workspace Member endpoint (`POST /v1/organizations/workspaces/{workspace_id}/members`) adds a user to a Workspace and returns a `WorkspaceMember` object. The object's `type` field states the object type, and for Workspace Members it is always `"workspace_member"`, whichever user, Workspace or role is involved. Yuki can filter on that one string:

```bash
jq 'select(.type == "workspace_member")' responses.json
```

Rows that pass the filter have the `WorkspaceMember` shape, so her pipeline can go on to read `user_id`, `workspace_id` and `workspace_role` from them.